A data engineer leaves long Claude Code sessions in auto mode and resumes them the next morning in a fresh process. She has two questions. Does the permission classifier, which reviews actions in auto mode, rebuild its prompt cache after a resume? And when a command is denied, does Claude read the denial as applying only to that exact command?

Claude Code 2.1.281 improved both points. After a session is resumed in a new process, the permission classifier can now reuse its earlier prompt cache instead of rewriting it. The release also improved the auto mode denial message so that Claude treats a denial as covering the outcome, not only the exact command. For her, a denied action is meant to be understood as denying the result it would have produced.